**Q: One of my agent sessions messages another, and sometimes the receiving side declines it. My host used to see nothing at all. Is there a signal now?**

There is. Version 0.3.238 of the Claude Agent SDK for TypeScript added a `command_lifecycle` state named `refused`. It is reported when a cross-session peer message, meaning a message from another session, is declined by the session's receive-side policy.

Before 0.3.238, a declined peer message produced no lifecycle frames, which explains the silence you saw. `refused` is a terminal state, so a host that tracks `command_lifecycle` should treat that message as finished when it appears. If your code lists terminal states explicitly, add `refused` to the list when you upgrade.